A small app studio in Leeds has no lawyer at all. Its product owner has run a launch review, been asked whether an attorney has looked at it, and now has to work out where to find one.

The launch-review skill in the product-legal plugin, from Anthropic's claude-for-legal repository, includes a pointer for users whose configured role is Non-lawyer. It names the professional regulator's referral service as the fastest starting point for finding a lawyer. The examples it lists are the state bar in the US; the SRA or Bar Standards Board in England & Wales; the Law Society in Scotland, Northern Ireland, Ireland, Canada or Australia; or the equivalent in the user's jurisdiction.

For the Leeds studio, that means the SRA or Bar Standards Board. The pointer accompanies a 1-page brief that the skill tells Claude to prepare for the user to bring to the attorney.